**Smart Reports MCP on Claude Enterprise: who can use it, and is it on already?**

Owners, admins, and custom roles with Analytics access can use Smart Reports MCP. A person in a custom role therefore qualifies only when that role has Analytics access. The feature is off by default, so it must be enabled first: an Owner turns it on for the organization, and each person who wants it then turns it on in their own settings. As announced on Dec 17, 2026, Smart Reports MCP is in beta for eligible Claude Enterprise organizations. It lets admins ask Claude in a regular chat how their organization uses Claude.